**Why two Team organizations can start with different publishing behavior**

One Claude Team organization may find that members can publish skills and plugins to the library with no review from the start, while another finds publishing disabled. The difference comes from the older "Share with organization" setting. A Team organization that had turned it off begins with Publishing at "Off", and any other Team organization begins at "Open".